A plant manager is about to take over a freshly built link to one of her systems. She asks what is going to go wrong with it and whom she should call when it does.

Handover in the Claude for Manufacturing custom-connector skill is meant to answer both. The skill sorts connectors into numbered tiers, and it tells Claude to state the specific failure mode for the tier that was built before handing the connector over. A tier 4 connector, for example, fails through schema drift. Claude is also to name who fixes it. The skill explains that a failure mode with no owner is one nobody responds to until a downstream skill reports something wrong and someone traces the problem back to the connector.